"Scaling Agentic Coding Across Your Organization," a guide by Anthropic, opens with a claim about the year before it was written. According to the guide, agentic coding tools like Claude Code became "table stakes for engineers" during that period, meaning a baseline expectation. It also describes these tools as serving as "a force multiplier for organizations of all sizes." Both characterizations are Anthropic's own.